Mei has hit a repeatable bug in one of the Model Context Protocol (MCP) SDKs. She goes to that SDK's GitHub repository looking for a forum-style tab to raise it, finds none, and considers reporting it in the main protocol repository instead.

The missing tab is normal. Each MCP SDK and project repository has its own issue tracker and its own Discord channel, and most of them have GitHub Discussions turned off and use Issues instead. The main exceptions are the modelcontextprotocol/modelcontextprotocol repository and the registry.

Mei should file her bug in the issue tracker of the SDK repository it affects. If she later wants to coordinate with other contributors on that SDK's development, its channel on the MCP Contributor Discord follows the naming pattern `#<lang>-sdk-dev`.